`helm upgrade` has new requirements when a Kubernetes deployment of self-hosted Claude Managed Agents moves up from 0.15.0 or earlier. The server values file must set `earlierNames`: `true` when the server's Deployment is named `cma-onprem`, `false` when it's named `cma-server`.

```yaml
earlierNames: true
```

Keep the setting for later upgrades, and with `true`, use the earlier object names in commands. If you run `egress.mode: gateway`, the sandbox values file must also name your server's Services, or the upgrade command fails.